The menu on a veterinary clinic's site spills onto a second line whenever the receptionist opens it in a mid-sized window. The freelancer who built it had changed the layout only at the standard tablet and desktop widths, so he can't see what he missed.

Anthropic's article "Build responsive web layouts", published October 10, 2025, addresses this. A breakpoint is the viewport width at which a media query changes the styles. The article says that choosing the right breakpoints requires understanding the specific content, not just generic device categories such as 768px for tablets or 1024px for desktop. Its example is a navigation menu that might need a breakpoint at 920px "because that's where menu items wrap, not because any device specification suggests it." For the freelancer, the width that matters is the one where his own menu items wrap.